"When was this role set up, and when did it last change?" An IT operations lead, Dana, asks this while tidying up the access roles in her team's Anthropic organization, and she wants both dates printed by Terraform.

Two read-only attributes of the `anthropic_beta_rbac_role` data source, part of the public beta Anthropic Terraform provider, hold the answer. The data source reads one RBAC (role-based access control) Role given its ID. `created_at` indicates when the RBAC Role was created, and `updated_at` indicates when it was last updated. Both are Strings containing an RFC 3339 datetime, a standard text format for a date and time, so any script Dana feeds them into should parse them as RFC 3339.

```hcl
data "anthropic_beta_rbac_role" "review" {
  rbac_role_id = var.role_id
}

output "created" {
  value = data.anthropic_beta_rbac_role.review.created_at
}

output "last_updated" {
  value = data.anthropic_beta_rbac_role.review.updated_at
}
```